# Decision guide: direct web search or dynamic filtering?

Claude's web search tool in the Messages API can be called along two paths, and the `allowed_callers` field selects between them. Every version of the tool accepts this field.

- **Direct:** `["direct"]`. This is the default on `web_search_20250305`.
- **From code execution:** `["code_execution_20260120"]`. This is the default on `web_search_20260209` and later. It enables dynamic filtering, where code trims search results before they reach the context window. Claude 4.6 and later models and Claude Mythos Preview support it.

**Does the model support programmatic tool calling?** If not, `allowed_callers: ["direct"]` is required on the newer versions.

```json
{
  "type": "web_search_20260318",
  "name": "web_search",
  "allowed_callers": ["direct"]
}
```

**How will you detect an exhausted search limit?** When direct calls go past `max_uses`, the `web_search_tool_result` carries the error code `max_uses_exceeded`. On the code execution path, the run itself finishes with an error, so your handling looks in a different place.

**Do you want raw results left out of the response?** Only the code execution path offers that. On `web_search_20260318` or later, `"response_inclusion": "excluded"` removes the nested `server_tool_use` and result block pairs once a completed code execution call in the same response has consumed them. Without the setting, the value is `"full"` and the blocks stay.

Results of direct calls are returned whole whatever `response_inclusion` says. The same holds for code execution calls that paused before finishing. In both cases you receive the blocks so that you can send them back with the next request.